**Acceptance checklist: an AI security server for Inference hooks**

Use this list to sign off the server that will return allow or deny verdicts to Inference hooks in a Claude Enterprise organization. Where a miss has a matching **Test connection** result, the item names it.

**Address**
- The URL is `https://` on port 443. Failing the structural check gives "URL rejected".
- The host is publicly routable and sits on a domain you control. It is not an ngrok host or another reverse tunnel, because Anthropic's network policy blocks those, for testing too.

**Response**
- Verdicts return as HTTP 200 from that exact URL. Other statuses give "Non-200 status", and redirects count as failures because they aren't followed.
- The body is a valid verdict; otherwise the result is "Unparseable response".
- The verdict arrives within the timeout; otherwise the result is "Timeout".

**Signature**
- The server verifies each request's signature with the webhook signing secret.
- The secret was captured when the first endpoint save displayed it. It appears once, and a lost one has to be rotated.
- The organization has a secret at all. Without one the test returns "Signing secret required"; click **Generate secret** under **Request signing** and test again.

**Custom headers the server expects**
- Names contain `-` rather than `_` and stick to standard HTTP token characters.
- No name is reserved. That rules out `Host`, `Content-*` and other request-framing headers, proxy and cookie headers, client-address headers like `X-Forwarded-*`, the `webhook-*` signature headers, and anything starting with `X-Anthropic-`.
- Values are printable ASCII.